**Zero `prefix_binding_mismatch` entries, zero errors. How much does that tell me?**

Less than it seems. A `prefix_binding_mismatch` entry in a Claude API response's `input_transformations` array marks a thinking block that failed the prefix check because content before it changed. A run with no such entry and no error shows only that the blocks it checked are valid, in the sessions you ran.

The result proves nothing in these cases:

- The session contained no thinking blocks.
- Your code strips all thinking from the history.
- The model lacks preserved thinking (`claude-haiku-5-5` and `claude-opus-5-6` are two that have it).
- You left out the `thinking-binding-controls-2026-08-01` beta header, and the model might let failing blocks through without an error.